Before writing an internal status board for a fitness-class booking service, a backend developer files a request to be granted the security review screen in claude.ai. He assumes his script's API calls will be rejected unless he can open that screen himself.

That assumption is wrong. When the Compliance API answers a call, it does not check any member's access to the Security posture page. Page roles such as **Can view** and **Can manage** govern what a member can do on the page in claude.ai, so granting him one or removing it makes no difference to that check.

The page's on or off state does matter. If someone turns the page off, the Compliance API's Security posture endpoint returns 404 for the organization until the page is turned on.